`memory_store.created`, `memory_store.archived` and `memory_store.deleted` are the three memory store events that a webhook endpoint can subscribe to in Claude Managed Agents (beta). The first fires when a store is created, whether you created it or an Anthropic-operated process cloned one of your existing stores. The second fires on archival, although archiving a store that is already archived emits nothing. The third fires on deletion, and that includes deleting a store that was archived earlier. The memories inside a store, and their memory versions, have no webhook events of their own.